Defining work for every agent in a swarm takes four answers per agent: what to call it, what task it has, what it depends on, and which base branch its PR uses. Suggested names include auth-agent, api-agent, ui-agent and db-agent. Task types are Authentication, API Endpoints, UI Components, Database, Testing and Documentation, and the branch choices are main, staging and develop. Claude repeats these AskUserQuestion prompts for agents 1 through the chosen count. This loop is the Guided mode of the multi-agent-swarm plugin's launch command, an example in the command-development skill of Anthropic's plugin-dev plugin for Claude Code.